A Claude Code plugin is a directory of skills, agents, hooks, and MCP servers, plus a `plugin.json` manifest that names it. When you build one locally, it exists only on your own machine. Three routes get it to other people. You can send it directly to a few people, list it in your own marketplace, or submit it to Anthropic's directory. Direct sending needs no publishing, a marketplace lets teammates install the plugin by name, and the directory requires passing a review first.